`add_beta()` adds a beta header to a request in the Rust SDK for the Claude API, which is in beta. It takes the beta's name as a string. The call is needed for beta features because setting a beta field on the params does not add its header. Below, `.fallbacks()` sets the field for server-side refusal fallbacks, and `add_beta()` supplies the matching header.

```rust
use anthropic::types::beta::messages::{BetaFallbacksParam, BetaMessageParam, MessageCreateParams};

let params = MessageCreateParams::new("claude-opus-5-6", [BetaMessageParam::user("Hello")], 16000)
    .add_beta("server-side-fallback-2026-07-01")
    .fallbacks(BetaFallbacksParam::Default);
```